An SSH program that is absent, can't be run, or is too old stops a Claude Desktop SSH remote session when `sshClientPath` points to it. On Windows, the same failure follows if the named program falls short of the conditions set for a Git for Windows client or a client installed per user. To learn which program to inspect, read the path under **View details**. The user sees these problems as the card "Ask your IT team to fix the configured SSH program".